In a single month, its first in use, one AI agent handled 18,000 differences between financial records, looking across multiple systems to investigate each and identify what caused it. Finance professionals call these differences breaks. The figure comes from Anthropic's December 18, 2026 article, and the agent is the one Morgan Stanley built with Anthropic on Claude Sonnet 4.6 to assist its controllers.